One marker per turn is enough, even when Claude issued five desktop actions in that turn as a batch action. Extra markers within the batch behave as a single one while each still uses up a slot out of four. The layout that keeps prompt caching effective fixes one slot after the system prompt and tool definitions and spends up to three on the last `tool_result` block of each recent turn, advancing them every turn. These markers are the Claude API's `cache_control` breakpoints, applied to a computer use loop.